"Summarize the customer feedback" was all a product manager wrote, and the reply came back as a long list that he couldn't use in his planning meeting.

A request to Claude Tag works better when it leads with the goal. He should say what he is trying to accomplish and why, describe what a good result looks like, and say where it will go. Steps and constraints belong in the request only when he cares about them. For example:

```
@Claude I'm choosing next quarter's top three fixes at Thursday's planning meeting. Group this month's feedback into themes on one page I can paste into the agenda. Rank themes by how often they come up.
```

Knowing the intent lets Claude make sensible calls on the details he left unstated.